**Code review: a Python helper for Claude Enterprise audit log rows**

The submitted function takes one Claude Enterprise audit log entry, already loaded as a dict, and tries to name the project it concerns.

```python
def project_of(row):
    entity = row["entity_info"]
    return entity["metadata"]["project_uuid"], entity["name"].upper()
```

**Comment 1: titles aren't there.** Audit logs export only the unique identifiers of chats and projects, never their titles or content. Key the report on UUIDs. If chat inputs and outputs are needed, a Primary Owner gets them from a data export.

**Comment 2: two fields are nullable.** Entity info consists of `type`, `uuid`, `name` and `metadata`. The `name` field is a str or None and `metadata` is a dict or None, so both accesses can crash.

**Comment 3: `project_uuid` depends on the entity type.** It is metadata for `chat_project_document`, and for `chat_conversation` when the conversation is in a project. A `chat_project` has `is_private` instead, and its own `uuid` identifies it. The other types carry unrelated metadata: `account` has `email_address`, `invite` has `role`, `sso_connection` has `connection_type`, `state` and `domains`, and `file` has none.

**Comment 4: cover both groups of project events.** `project_created`, `project_renamed`, `project_deleted` and `project_visibility_changed` (event info `updated_privacy`) affect a `chat_project`. `project_document_created` and `project_document_deleted` affect a `chat_project_document`.

```python
def project_of(row):
    entity = row.get("entity_info") or {}
    metadata = entity.get("metadata") or {}
    if entity.get("type") == "chat_project":
        return entity["uuid"]
    if entity.get("type") in ("chat_project_document", "chat_conversation"):
        return metadata.get("project_uuid")
    return None
```

The revision returns None for standalone conversations and for entities unrelated to projects.